Token generation belongs on the server and nowhere else, and the SDK secret must never be shipped inside the app. A React Native app that uses the Zoom Meeting SDK wrapper should therefore not create its own tokens or carry the secret. Both rules come from the security model in the Zoom plugin, the Claude plugin for Zoom integrations stored under `partner-built/zoom-plugin` in the `anthropics/knowledge-work-plugins` repository.